**When to inspect the base URL proxy**

A proxy set through a base URL key is optional for Claude Desktop on 3P deployments that use the Claude API as their provider. Where one is in place, it becomes the thing to inspect at a specific point while testing whether the provider reviews Auto mode actions. That point comes when the results table for "Test Auto mode checks on one device" says to check a gateway.